**Turning our federated Claude API pod spec into a shared template for other teams. Which Anthropic settings should it carry, and does each team need its own refresh logic?**

For Workload Identity Federation (WIF) on Kubernetes, `ANTHROPIC_IDENTITY_TOKEN_FILE` locates the projected service account token, and four more variables supply IDs:

```yaml
- name: ANTHROPIC_FEDERATION_RULE_ID
  value: fdrl_...
- name: ANTHROPIC_ORGANIZATION_ID
  value: 00000000-0000-0000-0000-000000000000
- name: ANTHROPIC_SERVICE_ACCOUNT_ID
  value: svac_...
- name: ANTHROPIC_WORKSPACE_ID
  value: wrkspc_...
```

`ANTHROPIC_WORKSPACE_ID` is required when the federation rule covers multiple workspaces. The rule is the Anthropic-side object that maps matching Kubernetes tokens to an Anthropic service account.

Teams don't have to write renewal code. Once the variables are in the pod's environment, the Anthropic SDK refreshes the Anthropic access token automatically.